**What an organization is in Claude Enterprise**

In Claude Enterprise, an *organization* is the boundary drawn around a set of members, groups, settings, and data. The term refers to that boundary inside Claude and not to the company that buys the product. Each contract with Anthropic creates at least one organization.

Content does not pass between organizations. A project, conversation, artifact, or custom skill made in one organization can't be reached from another, and the organization settings chosen in one don't apply in the next. Very large deployments have a partial exception available: a linked parent/child organization structure, which softens parts of this separation.

A Claude Enterprise rollout is framed as five decisions. The first, called Structure & Identity, settles how many organizations the company runs, and every other decision sits inside that answer.

One organization is the right count unless one of three situations is true of the company:

1. Business units need separate contracts with Anthropic.
2. The company runs distinct identity providers that can't be joined into one shared sign-in.
3. One part of the company must be walled off from another's data, by regulation or contract.

When none of the three holds, a single organization keeps the controls in one place and leaves internal separation to groups. It also means that each later rollout decision is made once, where a company with several organizations makes it once per organization.